**Q: If Claude uses my connected email from a Slack channel, whose permissions does it have, and who shows up as having done the action?**

Yours, on both counts. When Claude Tag uses your personal connectors (the tools on your own claude.ai account) for a request you make in a Slack channel, three rules apply. Claude asks you before it starts using them. It works with your permissions, so it reaches only what your account can reach and nothing beyond that. And it records what it does under your name. This differs from Claude Tag connectors that an admin attaches to a channel, which use the account the admin set up for Claude in each service.